`ant --help` prints, locally in the terminal, the list of API resources exposed by `ant`, the command-line interface for the Claude API. A resource is the first part of the CLI's `resource action` command pattern, such as `models` in `ant models list`. Each resource that the CLI exposes is also documented in the API reference.

```bash
ant --help
```